**We're retiring an old agent in Claude Managed Agents. If I archive it, will webhooks tell me about the schedules attached to it, and what other deployment events should I handle?**

They will. `deployment.archived` fires when a scheduled deployment is archived directly, and also as a result of archiving or deleting the agent. The full set has six types:

- `deployment.created`: a scheduled deployment was created.
- `deployment.updated`: properties changed, such as an edited schedule.
- `deployment.paused`: it was paused by request, or automatically after a scheduled run failed with a non-recoverable error.
- `deployment.unpaused`: the schedule resumes.
- `deployment.archived`: as described above.
- `deployment.deleted`: the deployment is permanently gone, with no object to fetch, so the event is final.